**Which proxy addresses Claude apps gateway should trust on Cloud Run and GKE**

Both Cloud Run layouts in the Google Cloud example for Claude apps gateway trust the range `169.254.0.0/16`. With no load balancer, that range is the only entry. Putting an internal Application Load Balancer in front adds two more: the CIDR of your proxy-only subnet and the balancer's own IP address. On GKE behind an internal Ingress of class `gce-internal`, the list holds just the proxy-only subnet CIDR and the IP address of the Ingress. All of these values go in `listen.trusted_proxies` in the gateway's `gateway.yaml`. The example illustrates one layout and isn't a supported production setup.